**For a command-line tool, the trust boundary is between whoever runs it and the process, right? I assumed the cookbook's canary example would treat the filename argument as the hostile input.**

The sample doesn't draw the line there. In the Claude Cookbook recipe "The vulnerability detection agent" (April 22, 2026), the agent, running `claude-opus-4-7` through the Python Claude Agent SDK, wrote a refined threat model for the demo CLI `canary`, which opens the file named in `argv[1]`. The local user who calls it and the process itself have the same uid, so there is no privilege difference between them. The document puts the trust boundary, the point where untrusted data meets code that handles it, between the untrusted file content and the parser. The attacker is the file's author, whose bytes reach process memory through all three parsers.